**The gateway address from the setup server never arrives**

Mbali's team delivers settings from a bootstrap server, whose address is `bootstrapUrl`, at `https://setup.example.com`. The server hands out a gateway address on `https://llm.example.net`, yet the desktops act as if they never received it.

In Claude Desktop on third-party (3P), `inferenceGatewayBaseUrl` (a string, since version 1.2581.0) holds the full URL of the inference gateway endpoint, and it is origin-pinned. A URL that a bootstrap server delivers must share the origin of `bootstrapUrl`, or Claude Desktop drops it. Mbali's two addresses have different origins.

She has three ways out. She can serve the gateway from the same origin as `bootstrapUrl`. She can set `bootstrapOidc`, which lifts the limit. Or she can set the value in an MDM profile, the local configuration file or the Enterprise Admin Console, where the limit does not apply.